A quiz night organizer wants a scoreboard across the lower part of his video that changes as he clicks in his app's side panel. A fixed picture would not be enough.

For interactive overlays controlled from the sidebar app, the camera mode guide in the Zoom plugin of Anthropic's knowledge-work-plugins repository recommends `zoomSdk.drawWebView`. In Zoom Apps SDK camera mode, which draws on the user's own camera feed, the webview renders the app's home URL off-screen. It can cover the whole camera frame or only part of it, depending on the position and size passed in:

```javascript
// Draw webview filling entire camera frame
await zoomSdk.drawWebView({
  x: 0, y: 0,
  width: rtWidth, height: rtHeight,
  zIndex: 2
});

// Or partial overlay (bottom third)
await zoomSdk.drawWebView({
  x: 0, y: rtHeight * 0.67,
  width: rtWidth, height: rtHeight * 0.33,
  zIndex: 2
});
```

With `rtWidth` and `rtHeight` as the virtual camera frame size, the second call suits the scoreboard.